Prospects are not added to a business owner's CRM (customer relationship management system) until the owner has approved the write. Before that point, the owner receives two things in order: a chat summary of the prospect list and then an XLSX spreadsheet. This three-step delivery order is set by the output template of lead-finder, a skill in Anthropic's Small Business plugin, published in the GitHub repository anthropics/knowledge-work-plugins.